The `"excluded"` option of `response_inclusion`, on the Claude API web search tool from `web_search_20260318` onward, has two fixed exceptions. Results of searches that Claude called directly always appear in full. So do results from a code execution call that paused before it completed. The API keeps both kinds because the developer sends them back in the next request. Only search results consumed by a code execution call that completed in the same response are dropped, along with their nested `server_tool_use` blocks.